To have a coding agent consult the latest standards-based patterns for a specific modern web feature, a user can simply ask about that feature. Anchor Positioning, scroll-driven animations, the Popover API, Container Queries and View Transitions are examples of what can be asked. This way of invoking guidance comes with the Modern Web Guidance plugin in the Claude marketplace.